A tutoring platform sends Claude Fable 5.2 everything from one-line vocabulary checks to multi-step physics problems. The developer wants shallower reasoning on the easy items and deeper reasoning on the hard ones, and has been trying to get there by adding "think briefly" to some prompts.

The Claude API has a direct control for this: the effort parameter. On Claude Fable 5.2 and Claude Mythos 5.2, adaptive thinking is always on, meaning the model determines when and how much to think, and effort governs how deeply it does so. Both models support all five effort levels.

A request that sets no effort runs at the default, `high`. The tutoring app can therefore choose a lower level for vocabulary checks and leave physics at `high`. Teams coming from Claude Fable 5.1 will find the five levels and the `high` default unchanged.